**My understanding is that Zoom Contact Center has two kinds of routing profile and that the API offers the same operations for both. Is that accurate?**

It is. The Routing Profiles tag has 10 operations in the Contact Center endpoint inventory of the partner-built Zoom plugin (`anthropics/knowledge-work-plugins`), and they split evenly between agent routing profiles and consumer routing profiles.

Each type has five operations: list (GET), create (POST), get (GET), update (PATCH) and delete (DELETE). Agent routing profiles use paths that start with `/contact_center/agent_routing_profiles`, and consumer routing profiles use paths that start with `/contact_center/consumer_routing_profiles`. For both types, list and create act on the collection path, while get, update and delete add the profile's ID.